**`create_return` and the returns skill in the example run**

`create_return`, in the support-desk example of Anthropic's `anthropics/single-agent-loop-kit`, has a refusal built into it by the returns fold. The eval in the 2026-10-08 run never tried a return that the policy forbids, so that refusal is proven by the unit test in `fold-returns.diff` and not by the run. The check comparing results with and without the skill was not finished either, which leaves the run with no evidence on whether the returns skill earns its place.